There is no obvious "reply to tool" method in the client, which puzzles a developer whose ski-rental agent is waiting to hear whether size 27 boots are in stock. In Claude Managed Agents, the answer to a custom tool (a tool the application runs itself) travels as an event. The Anthropic Go SDK sends it through `client.Beta.Sessions.Events.Send`, with the session ID and an `Events` slice holding the `OfUserCustomToolResult` variant of `anthropic.BetaManagedAgentsEventParamsUnion`.

```go
_, err = client.Beta.Sessions.Events.Send(ctx, session.ID, anthropic.BetaSessionEventSendParams{
    Events: []anthropic.BetaManagedAgentsEventParamsUnion{{
        OfUserCustomToolResult: &anthropic.BetaManagedAgentsUserCustomToolResultEventParams{
            CustomToolUseID: "sevt_abc123", // ID of the agent.custom_tool_use event
            Content: []anthropic.BetaManagedAgentsUserCustomToolResultEventParamsContentUnion{{
                OfText: &anthropic.BetaManagedAgentsTextBlockParam{Text: "Three pairs of size 27 in stock."},
            }},
        },
    }},
})
if err != nil {
    panic(err)
}
```

Before any of this, the program checks the call's `evaluated_permission`. An `ask` is confirmed before the stock lookup runs, and a `deny` is never run or answered.